**Waiting on approval for more spend**

A team that takes its time approving more spend can lose a run: in Claude Managed Agents (beta), the lifetime of a workflow run, one execution of a program the agent wrote, continues to pass while the budget holds it paused. To get budget-paused runs moving, raise the session's budget or remove it. Removal is the only option if a model without a list price appears in the session's usage, and neither change resumes runs that an interrupt paused too. A run whose lifetime passes during the pause ends with `timeout_error`.